**When your key service refuses Anthropic's call**

If your key management service turns down Anthropic's call to a customer-managed encryption key (CMEK), Claude Platform requests fail with status 400 and the message "Customer-managed encryption key is disabled or revoked. Re-enable the key to restore access." First confirm that the key is enabled, and next that Anthropic still has access. AWS KMS users have two further checks: third, whether a policy that names workspaces has left out the current one, and fourth, whether an IP condition shuts out Anthropic's outbound addresses. The error for this situation is `cmek_key_disabled`.